The cookbook-audit skill in the anthropics/claude-cookbooks repository names seven core principles for Anthropic Cookbooks:

- Practical focus: accomplish specific tasks with working code.
- Problem-first framing: lead with the problem and the value delivered, not the machinery.
- Builder's perspective: write from the user's point of view.
- Agency-building: explain why approaches work, not just how.
- Transferable knowledge: teach patterns that apply beyond the example.
- Critical thinking: encourage users to question outputs, recognize limitations and make informed choices.
- Learning contracts: state learning objectives upfront and map back to them in conclusions.